Obtaining a Zoom webinar's join token for local recording is an operation with two listed OAuth scopes, not the three that most webinar endpoints have in the Zoom plugin's granular scopes reference (anthropics/knowledge-work-plugins on GitHub). A `:master` form is absent from its entry, which leaves the base scope and the `:admin` scope:

```
webinar:read:local_recording_token
webinar:read:local_recording_token:admin
```